Before scheduling an outdoor shoot, a photography marketplace's assistant checks the forecast. The developer has two sample calls in mind, one with a temperature unit and one without, and isn't sure where in the tool's JSON they belong.

In a Claude API tool definition they go in `input_examples`, an array of example input objects that sits alongside `name`, `description` and `input_schema`, not inside the schema:

```json
{
  "name": "get_weather",
  "description": "Get the current weather for a location",
  "input_schema": {
    "type": "object",
    "properties": {"location": {"type": "string"}, "unit": {"type": "string", "enum": ["celsius", "fahrenheit"]}},
    "required": ["location"]
  },
  "input_examples": [{"location": "San Francisco, CA", "unit": "fahrenheit"}, {"location": "New York, NY"}]
}
```

Each object is a complete input for the tool. Both include `location`, which is required, while only the first supplies the optional `unit`, so Claude sees both valid forms of the call.